Lecture recordings at Amira's university already live at web addresses. As the developer for the teaching support team, she would like to hand over a link for transcription and skip downloading and re-uploading each recording.

The Zoom plugin's Fast Mode Node Example has a branch for this. When no file is uploaded to its route, it calls Zoom Scribe's transcribe endpoint with `Content-Type: application/json` and a JSON body of `{ file: req.body.file, config }`. This is the form used for a URL-accessible media file: `file` comes from the caller's request body, and `config` is the transcription settings object, nested directly in the JSON. In the code, `token` is the signed JWT that the example generates.

```js
response = await fetch('https://api.zoom.us/v2/aiservices/scribe/transcribe', {
  method: 'POST',
  headers: {
    Authorization: `Bearer ${token}`,
    'Content-Type': 'application/json',
  },
  body: JSON.stringify({
    file: req.body.file,
    config,
  }),
});
```

Amira's client posts JSON with the lecture's URL in `file`.